**Moving from the Messages API to Claude Managed Agents: which pricing rules carry over**

Teams that already call Claude through the Messages API know its price modifiers. Most of them follow you into Claude Managed Agents, where Claude works inside stateful, interactive sessions, but one discount stays behind. The baseline is familiar: every token a session consumes is billed at the model's standard per-token rate. A separate charge for session runtime is added on top.

| Pricing rule | Applies in a Managed Agents session? | Details |
| --- | --- | --- |
| Prompt caching multipliers | Yes, identically | The cache read price depends on the model: $0.20 per million tokens on Claude Opus 5.6, $0.50 on Claude Opus 5 |
| Web search fee | Yes | $10 USD per 1,000 searches |
| Fast mode premium pricing | Yes, when enabled | Triggered by setting the agent's `model.speed` to `"fast"` |
| Data residency multiplier | Yes, when pinned | 1.1x on tokens when the agent's `model.inference_geo` is `"us"` |
| Batch API discount | No | Sessions have no batch mode |

Two of these rules are controlled by the agent's own configuration. An agent whose `model.speed` is `"fast"` pays the fast mode premium. An agent whose `model.inference_geo` is pinned to `"us"` has the tokens of every session that runs it billed at 1.1 times the standard rates, which matches what US-only inference costs on the Messages API.

The missing Batch API discount matters most to anyone migrating a batched workload. Because a session keeps state and exchanges messages interactively, it cannot be submitted as a batch, so a forecast should use undiscounted token prices.

These rules describe Anthropic's own rates. On Amazon Bedrock, AWS bills Managed Agents usage and those rates don't apply.